**We haven't touched the "always start with default" key. Does a user's model choice stick?**

It does. With `alwaysStartWithDefaultModel` unset in Claude Desktop on third-party (3P), the default model and its starting effort level apply only until a user picks a different model or effort level. Claude Desktop remembers that choice and starts the user's new conversations and sessions from it.

Projects are an exception. In Claude Desktop 20.12914.0 or later, a model that the user picks on a project's page applies only to the chats and tasks that the user starts there. If you'd prefer every new chat, task, and Code session to start on the default model, set the key to `true`.